Organizations working through Claude Platform on AWS don't send their key-registration requests to `api.anthropic.com`. The path stays `/v1/organizations/external_keys`, but the host is an AWS one that has your region built into it. To call Create External Key, which registers a KMS key as an external key config for the organization, set `AWS_REGION` and POST to this URL:

```
https://aws-external-anthropic.$AWS_REGION.api.aws/v1/organizations/external_keys
```